For a study of group discussion, a graduate student in linguistics needs three things from every automatically transcribed line in a Zoom session: what was said, who said it, and whether the line is final.

In the Zoom Meeting SDK for Windows, all three come from the `ILiveTranscriptionMessageInfo` object passed to the transcription handlers, as the Zoom plugin's captions example in anthropics/knowledge-work-plugins shows. `GetMessageOperationType()` returns an `SDKLiveTranscriptionOperationType`, which the example compares with the value for a complete message. `GetMessageContent()` returns the text as `const zchar_t*`. The result of `GetSpeakerID()` is read into an `unsigned int`, which gives her a number for grouping lines by speaker.

```cpp
SDKLiveTranscriptionOperationType opType = messageInfo->GetMessageOperationType();
if (opType == SDK_LiveTranscription_OperationType_Complete) {
    const zchar_t* content = messageInfo->GetMessageContent();
    unsigned int speakerId = messageInfo->GetSpeakerID();
}
```